**My runbook for "Your own server certificate" on a Claude Enterprise MCP tunnel always starts with "create a root CA". A colleague says that's wrong for repeat installs. Who's right?**

Your colleague is, provided that you already created a certificate authority (CA) for this option and it's active on the tunnel. A tunnel has two places for CAs, and a new CA takes one of them.

For a repeat install, use the existing `ca.crt` and skip two steps: creating the CA and adding the CA to the tunnel with an Owner. The remaining steps stay in the runbook. Issue `tls.crt` and `tls.key` directly from that CA, check the server certificate and continue only if it passes, and then give it to the proxy through the `tunnel-tls` Secret.